One event in a plant can appear in two systems with times an hour apart, and each system can still be right about its own clock. The cause is that systems record time differently: one may keep local plant time, another UTC, and a third may store naive timestamps that have no zone. This explanation is given in `absent-is-not-zero.md`, the guidance file shared by the skills of Anthropic's Claude for Manufacturing plugin.